A solutions architect has completed all nine chapters of her course and now faces bigger questions. She wants to link several prompts together, let Claude work with tools, measure how well her prompts perform, and bring in information through search. She looks for where the course goes next.

The appendix of the Bedrock Edition of Anthropic's Prompt Engineering Interactive Tutorial is titled "Beyond Standard Prompting," and it lists four topics:

- chaining prompts
- tool use
- empirical performance evaluations
- search & retrieval

The course README describes the appendix as holding "even more advanced methods" than the 9 chapters, and the table of contents places it after Chapter 9, Building Complex Prompts (Industry Use Cases). The architect finds it in the `prompt_engineering_interactive_tutorial/AmazonBedrock` course of the anthropics/courses GitHub repository, where each of her four questions has a matching topic.